**Choosing a `server` value by what Claude needs to reach**

For pull requests, issues, repositories, and other GitHub data, whether on github.com or GitHub Enterprise Server, the bundled MCP server in Claude Desktop on third-party (3P) deployments is `github`. To let Claude search the web using Brave, Tavily, Exa, or a self-hosted search endpoint, the value is `websearch`. Access to Teams, SharePoint, OneDrive, and Outlook mail and calendar goes through Microsoft Graph with `microsoft365`. Each value goes in the `server` field of a `managedMcpServers` entry, and these three are the built-in servers that the app includes.